**Q: I assumed Claude's prompt cache would tolerate small edits. I only change one date at the top of my system prompt, and the big document below it stays the same. Won't the document still be cached?**

No. Prompt caching in the Claude API is a prefix match, where the prefix is the leading content of the request. A change to any byte anywhere in that prefix invalidates everything after it. The size of the edit makes no difference, so one altered date ahead of your document invalidates the cached document as well.

In Python, `datetime.now()` or a UUID in the system prompt is a known cause of this. To check, print `response.usage.cache_read_input_tokens`, the count of tokens served from the cache. A zero across repeated requests that should share a prefix means something is silently invalidating it.